**We finished an internal investigation and the memo is privileged. Is there something in Anthropic's legal plugins for telling other people what it found?**

Yes. The Employment Counsel plugin (`employment-legal`) in Anthropic's claude-for-legal GitHub repository includes a skill called `investigation-summary`. It starts from the privileged investigation memo and drafts a stripped-down summary suited to one audience, in an HR, leadership or outside counsel version. The skill is meant for the situation in which an investigation memo has to be communicated to an audience that should not see the full privileged work product. According to the plugin's README, every output of the plugin is a draft for attorney review and not a legal conclusion, so a lawyer reviews and verifies the summary.